Quality, analysis, catalog stats, status and portal finding are the subjects that show up in the names of six tools for open data portals built on CKAN. Two refer to MQA quality: `ckan_get_mqa_quality` and `ckan_get_mqa_quality_details`. The other four are `ckan_find_portals`, `ckan_status_show`, `ckan_catalog_stats` and `ckan_analyze_datasets`. These six are among the 20 tools listed for CKAN MCP Server, a Claude marketplace plugin.